**Briefing: what the `regulatory-legal` setup interview learns, and from where**

*Subject.* The `cold-start-interview` skill of the Regulatory Counsel Plugin (`regulatory-legal`), in the GitHub repository anthropics/claude-for-legal.

*Aim.* The skill builds a regulator watchlist, indexes the policy library and learns a materiality threshold, which is the user's own definition of "material." Its reasoning is that regulators publish constantly and most of what they publish doesn't matter to any one user, so the monitor needs that definition to surface signal instead of noise.

*Time required.* Users choose between two setups. The quick one, at about 2 minutes, records role, practice setting and primary regulatory regime. The full one, at 15 minutes, adds the full watchlist, materiality thresholds, feed cadence, policy library index and comment-period sources. A quick setup can be upgraded whenever the user likes with `/regulatory-legal:cold-start-interview --full`.

*Permitted inputs.* The interview draws only on what the user types and on documents the user points at or pastes in. The skill instructs Claude not to pre-populate answers from `~/CLAUDE.md` in the home directory, from `~/user.md`, or from other personal memory.

*Reporting on connectors.* A similar restraint applies to integrations. A ✓ requires an MCP tool call that actually succeeded. A connector that has been configured but not tested gets ⚪ and a one-line how-to for confirming it. Declarations in `.mcp.json` can never justify a ✓ by themselves, because, according to the skill, that leads users to believe something is wired up when it isn't.